**`reuse` for a classifier's earlier answer**

The `reuse` key in `.claude/approvals.yml` can let Claude Approvals keep a classifier's earlier review or answer after a push. Write a condition for that classifier under `reuse`, in the form `<classifier>: <condition>`, in an enforced rule. The condition can read `claude/diff`, a classifier that rates how much the pull request changed since an approval or an earlier answer.

```yaml
    reuse:
      claude/code_review: "claude/diff <= same_intent"
```

Some pushes can still get a new, billed review.